An Outcomes loop in the Claude Managed Agents beta either keeps going after a grading pass or stops. It keeps going when the grader agent finds unmet rubric criteria and the writer agent is sent back to revise, a case reported as `needs_revision`. It has stopped when the reported value is `satisfied`, `max_iterations_reached`, `failed` or `interrupted`, so a client that waits only for `satisfied` misses three endings. These values appear in `result` on the `span.outcome_evaluation_end` event.